**Q: With no coordinator, what stops agents on a shared store from doing the same work twice?**

A: Engineering fixes do: locking, versioning and partitioning are the known remedies that Anthropic names for duplicate work and concurrent writes. The risk itself is real. Anthropic's post "Multi-agent coordination patterns" (April 10, 2026) says that without explicit coordination, agents in the shared state pattern, where all agents read and write one persistent store, may duplicate work or pursue contradictory approaches. Two agents might independently investigate the same lead. Outcomes are also less predictable, because system behavior is produced by agent interactions rather than by top-down design.